While coding on his laptop, Andrei can get a quick mockup from Claude right next to his work. When he connects to the team's remote build server, the same request gets nowhere.

The difference is where the session runs. In Claude Desktop on third-party (3P) 20.3155.0 or later, the Design and Slides commands `/design` and `/slides` work in a Code session that runs on the user's computer, and the design or deck opens beside the session. Claude's design and deck tools aren't available in Code sessions that run over SSH or in WSL, or that start through a launcher. Versions before 20.3155.0 have the tools in no Code session at all.

Andrei's remote session uses SSH, so he returns to a session on his laptop and types `/design` followed by the mockup he wants.